**Self-check exercise: three teams, three Claude integrations**

Read each scenario, decide what the team needs from Claude Platform OAuth, and compare with the answer. Claude Platform OAuth is a beta service in which people approve a product's request with their Claude account. Its endpoints, parameters, and behavior can change, and it might not be suitable for production use.

**Scenario 1.** A recipe site generates meal plans by calling Claude with the site's own organization credentials. The site absorbs the cost and keeps its existing login. Which OAuth app should it create?

*Answer.* None. Calling Claude for your own product with your organization's credentials falls under ordinary Claude API authentication.

**Scenario 2.** A note-taking product finds that many visitors already use Claude and dislike choosing another password. What fits?

*Answer.* Signing in with Claude, which lets them both sign up and log in with their Claude account. The team sets up an OAuth app (the product's registration with Anthropic) for sign-in, and publishes it for review to open it to any Claude user.

**Scenario 3.** A spreadsheet tool wants business customers to pay for its Claude usage themselves. Its back end already receives tokens from an OpenID Connect issuer. Which feature applies, and can the issuer stay?

*Answer.* Linked billing applies, as it routes payment through each customer's own Claude organization, which must pay Anthropic directly. The issuer can stay. Workload Identity Federation lets the back end use the issuer's token to authenticate requests to `auth.claude.com`, whichever OpenID Connect issuer it is. Customers are then linked through the authorization code flow with PKCE.